Priya starts long refactors in Claude Code and then leaves her desk. She comes back an hour later to find the session stuck on a question about running a shell command, with no work done since.

Permission relay in Claude Code channels fits this. A channel is an MCP server that pushes outside events into a Claude Code session, and a two-way channel, such as a chat bridge, can opt in to receive the same approval prompt that opens in the terminal and forward it to her phone. Both prompts stay live. Claude Code applies whichever answer arrives first and closes the other.

Channels are in research preview, and Team and Enterprise organizations must explicitly enable them. The channel should declare the relay capability only if it authenticates senders, because anyone who can reply through it can approve or deny tool use.